**Q: Our code rebuilds the `messages` array on every Claude API request, and it always slides the effort-setting system message down to just before the newest user turn. Any harm in that?**

There can be. With per-message effort (beta), you add the `system` message after everything you've already sent, and then it stays in that position on later requests. On models with preserved thinking, moving the message invalidates the thinking blocks that come after it. Removing it, or inserting it earlier in the history, does the same. The `prefix_mismatch_behavior` setting governs how the API handles those invalidated blocks.

Sliding the message forward is also unnecessary, because the level it sets stays in effect until a later message changes it. For another change, append a new effort `system` message.